**Q: I'm new to this plugin and a bit curious. When I ask the crm-autopilot skill to tidy up a deal, what does it actually look at before it says anything?**

Going by the cleanup example for crm-autopilot in Anthropic's Small Business plugin, it pulls three things: the HubSpot deal record, the email threads from the last 14 days involving the deal's contacts, and calendar events from that same 14-day window. Because the user names the deal explicitly ("Acme Q2 Expansion"), the skill needs no step to work out which deal is meant. It then checks the people on those recent emails and meetings: Sarah and Ben are on the deal, while Maria Chen is neither on the deal nor in HubSpot.